**From the problem to the tool to the assignment**

A creative professional deciding what to hand to AI can move through three steps: get clear on the real problem, come to understand the tool, and only then assign the work. Claude Academy's AI Fluency for Creative Work course names these steps Problem Awareness, Platform Awareness and Task Delegation, in that sequence. Taken together, the three are what the course calls Delegation.